Late on a Friday, a climate modeler starts an analysis that will run for hours on his group's cluster. He does not want to stay at his office desk until it finishes, but he would like to see how it is going from home or on the train.

Claude Science, Anthropic's research product, allows this now that it runs inside Claude on web and desktop, a move from a standalone app that Anthropic announced on December 15, 2026. There is no separate software to install. Once a user is set up, they can check in on long-running analyses from another computer or from the Claude mobile app. With his setup already done, the modeler can leave the office and look at the job from his home laptop or from the mobile app on his phone.